A solo planner has just linked his tools and hasn't picked a household to work on. He wonders whether he must choose one before he can see the assistant do anything.

He doesn't have to. In Anthropic's Claude for Financial Advisors plugin, the onboarding example for CAISey, which is CAIS's assistant, is an education question: "What is an interval fund, and how do its repurchase windows work?" CAISey answers it from CAIS IQ, the education content that CAIS provides. Because the question names no client, it needs no client data. Once CAIS is connected during onboarding, the planner can see the kind of answer CAISey gives on a general topic without any of his households being involved in the example.